**Lab: renew a certificate, limit egress, then test**

Use a practice release of Anthropic's Helm chart for MCP tunnels on Claude Platform (research preview), installed without programmatic access. This mode has no renewal CronJob.

**Task 1: renew the server certificate.** From the `mcp-tunnel/` directory you kept after install, run:

```bash
export TUNNEL_DOMAIN=YOUR_TUNNEL_DOMAIN_HERE
openssl req -new -key data/tls.key -out /tmp/server.csr \
  -subj "/CN=${TUNNEL_DOMAIN}"
openssl x509 -req -in /tmp/server.csr \
  -CA data/ca.crt -CAkey data/ca.key -CAcreateserial \
  -out data/tls.crt -days 90 -extfile data/tls.ext

kubectl -n mcp-tunnel create secret generic mcp-tunnel-cert \
  --from-file=tls.crt=data/tls.crt --from-file=tls.key=data/tls.key \
  --dry-run=client -o yaml | kubectl apply -f -
```

The existing CA signs the new certificate and must not be regenerated. The proxy hot-reloads the result from the Secret mount. With programmatic access (Workload Identity Federation), the `-cert-renew` CronJob follows the same principle: it signs locally with the CA stored in the Secret, calls no API, and needs only the Kubernetes RBAC that the chart grants.

**Task 2: restrict egress.** The proxy pod already refuses ingress, because `networkPolicy.ingress.enabled: true` is the default. Outbound limits are opt-in. Set `networkPolicy.egress.enabled: true`, and fill `networkPolicy.egress.mcpServers` with CIDR ranges or pod label selectors covering your upstream MCP servers. A separate value, `networkPolicy.egress.cloudflaredEgressCIDRs`, permits cloudflared to reach the tunnel edge. Apply the edited `values.yaml` with `helm upgrade`, passing `--version 2.1.0`.

**Task 3: test from Anthropic's side.** Use a tunneled server URL in a Managed Agent session or a Messages API request. After a failure, run `kubectl -n mcp-tunnel logs deploy/mcp-tunnel -c cloudflared`, and repeat it with `-c mcp-proxy`.